**Memo to the network team: egress needed for our MCP tunnel**

We are deploying an MCP tunnel on Claude Platform, a feature in research preview, and need one firewall change. This memo explains the request and heads off two likely follow-up questions.

*The request.* The stack includes cloudflared, which opens an outbound connection to the tunnel edge. Please permit outbound TCP and UDP on port 7844 to the edge. A firewall blocking that port is one of the common reasons a tunnel never connects, and if ours fails we will read the cloudflared logs before anything else.

*Does the proxy's address list describe this traffic?* No. Our configuration review mentions `10.0.0.0/8`, `172.16.0.0/12` and `192.168.0.0/16`, but those belong to the tunnel's proxy. They are the RFC1918 private ranges, and by default they are the only destinations the proxy will dial when it forwards a request to an upstream MCP server. The restriction guards against server-side request forgery (SSRF), and that proxy-to-upstream connection works over IPv4 only. The egress range that cloudflared uses to reach the edge comes from the tunnel's network requirements and applies to a separate hop, so the firewall rule should be written from that range.

*Will UDP warnings mean the rule is wrong?* cloudflared might print warnings about UDP receive buffer sizes. Those lines are a tuning hint for QUIC and do not report an error, so their presence alone is no reason to revisit the firewall change.